**Q: I'm handing our handbook to the claude-for-legal employment-legal plugin during setup. Am I right that later policy drafts get checked against it, so it isn't just read once and forgotten?**

Yes. The plugin's cold-start-interview skill says the handbook feeds /policy-drafting and /hiring-review, and every policy draft and offer-letter check is cross-referenced against what the handbook already commits to.

During setup, the skill has Claude read the current handbook for several things: what you have promised employees, which policies have jurisdictional variants (PTO accrual, final pay and leave), and whether there are state supplements. It also looks for gaps, meaning topics the handbook should cover but doesn't. The skill's example is a remote-first company whose handbook has no remote work policy.